Kwame has inherited a colleague's maintenance scripts. Several of them call Claude API organization endpoints to list network connections, read a secret token and replace it. He wants to know whether these calls are still current before he extends them.

The scripts use the organization tunnel endpoints, and the Claude API beta reference marks every one of them Deprecated:

```
GET  /v1/organizations/tunnels
GET  /v1/organizations/tunnels/{tunnel_id}
POST /v1/organizations/tunnels/{tunnel_id}/archive
POST /v1/organizations/tunnels/{tunnel_id}/reveal_token
POST /v1/organizations/tunnels/{tunnel_id}/rotate_token
```

In order, these are List Tunnels, Get Tunnel, Archive Tunnel, Reveal Tunnel Token and Rotate Tunnel Token. The two read operations use GET, and the three actions on a single tunnel use POST, including the one that reveals the token. The label applies equally to reading and to acting, so Kwame flags all five calls in the scripts as deprecated.